**Choosing a teammate layout for one session**

You can pick how Claude Code shows agent team teammates for just one run, without editing the `teammateMode` setting in `~/.claude/settings.json`. Pass the mode on the command line when you start the session. Searching the output of `claude --help` won't turn up the option, because it is experimental and isn't shown there. The option is `--teammate-mode`, used like this:

```bash
claude --teammate-mode auto
```